A school district's network administrator has only a terminal open when a teacher calls to say she left Claude logged in on a classroom computer. He wants one command and isn't sure what JSON to send.

None is needed. The Claude API's Sign Out User endpoint takes a POST with no body, and the member's ID goes in the path:

```bash
curl https://api.anthropic.com/v1/organizations/users/$USER_ID/sign_out \
    -X POST \
    -H 'Content-Length: 0' \
    -H 'anthropic-version: 2026-10-21' \
    -H 'anthropic-beta: admin-user-sign-out-2026-10-08' \
    -H "Authorization: Bearer $ANTHROPIC_API_KEY"
```

The `anthropic-version` header is optional. The `anthropic-beta` header is required, and leaving it out returns `400`. The endpoint is in beta for Claude Enterprise organizations, where the API key needs the `write:members` scope. The teacher is signed out wherever she uses Claude, including any individual plan, and can sign in again right away.